An infrastructure-as-code script at a solar-installation company keeps its Anthropic identity setup in sync. Its author plans for it to create every sign-in rule, including the admin rule it runs under and one for tunnel maintenance.

That plan exceeds what the token allows. In Workload Identity Federation, a federation rule turns an identity provider's JWT into an Anthropic access token with a given `oauth_scope`. A token scoped to `org:admin` has Admin API access, yet it can create or modify only rules scoped to `workspace:developer` or `workspace:inference`. Rules with `org:admin`, `workspace:manage_tunnels` or `flagged_messages:read` are beyond its reach.

A related limit applies to federation issuers, the records describing the identity provider. The token cannot update an issuer that backs a rule with any scope other than those two. The script should therefore manage only developer and inference rules, plus issuers that back nothing else.